An IT engineer at a logistics firm added the company's mandatory start-up script to her Claude Code settings an hour ago, yet the security dashboard still lists Claude Code background processes that never passed through it.

Nothing is wrong with her setting. `CLAUDE_CODE_PROCESS_WRAPPER`, the variable (Claude Code v2.1.208 or later, ignored on Windows) that routes Claude Code's own processes through a corporate launcher, is read once at startup. The background service that was already running, and every `claude` session she had open, continue to spawn unwrapped processes until they restart. She stops the on-demand service first:

```bash
claude daemon stop --any
```

The next command that needs the service, for example `claude agents`, brings up a wrapped one. After that she restarts each open `claude` session so those pick up the launcher too.